Halfway through a long data import, Mei's Model Context Protocol (MCP) server is blocked on two questions for the user: which date format applies, and whether to skip duplicate rows. Her draft reveals only the first question and leaves the second hidden, although both are outstanding.

The MCP Tasks Extension (SEP-2663, created 2026-04-27, Final) rules that out. A task is a `tools/call` that the server processes asynchronously while the client polls with `tasks/get`. When the status is `input_required`, the response includes an `inputRequests` field, defined by Multi Round-Trip Requests. That field MUST contain all outstanding server-to-client requests that need to be fulfilled before the task can proceed.

Mei's server therefore lists both questions, each under its own key, and the client answers through `tasks/update`. Because SEP-2663 is a historical record of the accepted design, the current MCP specification governs where they differ.